**Can we pick which Claude model everyone in our company starts on? And who's allowed to change it?**

Yes, if your organization is on the Enterprise plan. Default model settings let you choose the Claude model that new conversations start on. You can set a single default for the whole organization, or give specific custom roles their own defaults.

The settings live in Organization settings > Models. Three kinds of people can manage them: Primary Owners, Owners, and members whose custom role grants the Identity & Access permission. If you need to make the change and aren't an Owner or Primary Owner, check whether your custom role includes that permission.